**Briefing for administrators: access controls in Claude Code 2.1.283**

Four changes in the Claude Code 2.1.283 release affect what an organization allows or blocks.

*Models.* Two new managed settings work alongside `availableModels`, the setting whose entries say which models are allowed. Setting `availableModelsMatch` to `"exact"` narrows each `availableModels` entry to the one model version it names, so a new release stays blocked until it is listed. The second setting, `deniedModels`, blocks specific models, and the block holds even when `availableModels` allows them.

*Permission mode.* Interactive sessions that run on a third-party provider, or that have telemetry off, now start in auto mode when no permission mode is configured. A value in `permissions.defaultMode` still overrides this default.

*Skill deny rules.* A deny rule written as `Skill(anthropic-skills:<name>)` now also blocks that skill when Claude Desktop delivers it as a plugin. A deny rule written as `Skill(skill:<name>)` now matches the skill's alias and its display name.

*Slack search.* Claude Tag gained an admin setting called "Channels Claude can search". It limits Claude's Slack search to public channels that Claude has been added to, and it is set per organization, per workspace or per channel.

Of these four, the model settings and the Claude Tag setting are additions that an administrator configures. The auto mode default and the wider matching of skill deny rules are changes to existing behavior.